A crossword publisher generates puzzle packs through multi-phase agent runs. Its admin screen prints "crashed partway through" for every run-related error and tries to pull the finished pack out of that same error event. Editors find the message confusing, since some of those jobs never started at all.

Claude Managed Agents reports these jobs, called workflow runs, through events in the `workflow_run` namespace. The `workflow_run.error` event covers two cases: the server is reporting an error of a run, or it is reporting a start that it refused. The event type alone therefore doesn't show that any work took place, and a label such as "failed or could not start" is more accurate.

The outcome is delivered elsewhere. When a run ends, `workflow_run.status_ended` arrives with the run's `result`, so the code that collects the puzzle pack belongs in the handler for that event.